**I was told Claude's OpenAI-compatible endpoint quietly skips anything it doesn't understand. So why am I getting HTTP 400s?**

That description is only partly true. Claude's OpenAI SDK compatibility layer, which lets an official OpenAI SDK call the Claude API, ignores most unsupported fields without an error, but some settings make it reject the request. Check your payload for these:

- `n` with any value except 1
- `temperature` and `top_p` present in the same request
- `thinking` set to `{"type": "adaptive"}`
- a `response_format` that isn't `json_schema` with `strict: true`, such as `json_object` or `text`
- a content part of type `input_audio` or `file` inside a `user` message

Each of these returns a 400 error, so fix or remove the setting before sending the request again.